For a standard video conferencing UI built on the Zoom Video SDK for Windows, the partner-built Zoom plugin's guide recommends letting the SDK draw straight into your window. It credits that approach with best quality, no CPU overhead and automatic scaling. The application passes its window to `subscribeWithView(HWND, aspect, resolution)` on an `IZoomVideoSDKCanvas`, which it obtains by calling `GetVideoCanvas()` on an `IZoomVideoSDKUser`. This route is named the Canvas API.